An IT developer at a shipping broker wants a ticket opened whenever an employee asks for a connector in claude.ai. The ticket should carry the employee and, ideally, the connector.

The Activity Feed, the Compliance API's record of events, logs this moment as `admin_request_created`. The member who asked is the actor, and `request_type` is `enable_connector`, so the integration can match on both values. Reading the feed takes a key with `read:compliance_activities` or `read:org_audit`.

The activity doesn't name the connector. For that, the developer can turn to the Admin API's Connectors API, where `GET /v1/organizations/connector_requests` returns one entry for each connector that current members asked for. That API is in beta for Claude Enterprise, requires `anthropic-beta: ce-connectors-2026-09-16`, and is unavailable with HIPAA readiness enabled. A Compliance Access Key with `read:compliance_org_data` can read it while the Compliance API is on.